A career map is the final product of the exploration exercise in "AI in career planning," a lesson in Claude Academy's AI Fluency for Students course. To create it, the student asks Claude or another AI to summarize potential paths based on the discussion so far. The student then identifies 2-3 roles that genuinely interest them, notes the skill gaps between where they are and where they want to be, and saves the exploration for reference.